**`refuse` and idle notices**

`refuse` is an inbound control in Claude Code cross-session messaging, and inbound controls, the checks a session applies to what other sessions send it, cover idle notices just as they cover messages. With `refuse` on either side, nothing arrives. A watched session set to `refuse` drops the request without recording or answering it, so the subscription expires unanswered after 12 hours. An asking session set to `refuse` never subscribes. An idle notice is the one-time report that a local session went idle or exited, and it needs v2.1.236 or later in both sessions.